**`error.type=tool_error` on a tool span**

`error.type=tool_error` is set on an `anthropic.custom_tool_use` span when the function behind it raises while the Claude Python SDK tool runner is executing it. That OpenTelemetry span, which represents your function running, also gets status ERROR. The exception does not end the loop started by `client.beta.messages.tool_runner()`: the loop continues, and the error text becomes the tool result. SDK tracing is in beta, so span names and attributes can change between versions.